**Are the SDK span and the API span siblings?**

*Sketching an expected trace:* I drew my Java application's span at the top, with the Anthropic SDK span and the Claude API span next to each other underneath. Did I get that right?

Not quite: they form a chain. When Claude API spans are connected to your own OpenTelemetry traces, your application's span contains the SDK span, and the SDK span contains the API span. That makes three levels, each inside the previous one. You get this nesting by making the Anthropic Java SDK call from inside one of your own spans:

```java
Span span = tracer.spanBuilder("summarize_issues").startSpan();
try (Scope scope = span.makeCurrent()) {
    // ... SDK call ...
} finally {
    span.end();
}
```